**`thinking` left out of a Claude Opus 5 request**

`thinking` is the Claude API parameter that configures extended thinking, and Claude Opus 5 does not need it in order to think. With the parameter omitted, Claude Opus 5 runs adaptive thinking, exactly as if the request carried `thinking: { type: "adaptive" }`. This default differs from Opus 4.8 and Opus 4.7, on which omitting `thinking` meant no thinking at all.